**How can I see how much is in a project?**

*Hi all! I'm putting together a little dashboard of our Claude projects and would love to show how busy each one is. Does the Compliance API give me numbers for conversations and attached files?*

Yes, the Claude Compliance API's project details response (`GET /v1/compliance/apps/projects/{project_id}`) has two counts. `attachments_count` is the number of attachments the project contains. `chats_count` is its number of conversations.

Despite its name, `chats_count` doesn't always count chats. For a project where `is_coordinated` is false, it counts chats. Where `is_coordinated` is true, the conversations are remote sessions, and the field counts those, up to 5,000. If your dashboard shows 5,000 there, the real number may be higher.